`ActionResult` is the object that every action handler must return in the email-agent demo of Anthropic's claude-agent-sdk-demos repository, according to the demo's action-creator skill. An action is a one-click email operation that the user runs from the chat. Two fields are required: `success`, a boolean, and `message`, a human-readable string. Three are optional: `data` for structured data, `suggestedActions` for follow-up actions, and `refreshInbox` to refresh the inbox.

```typescript
return {
  success: true,                          // Required: boolean
  message: "Human-readable result",       // Required: string
  data: { key: "value" },                // Optional: structured data
  suggestedActions: [],                   // Optional: follow-up actions
  refreshInbox: true                      // Optional: refresh inbox
};
```